**Q: Archiving isn't deleting, right? I figured sandbox code could archive a vault credential, save a new one, and fall back to the old one if the save fails.**

That fallback doesn't exist. In Claude Managed Agents (beta), once a call that archives or deletes a vault or a vault credential succeeds, the old vault credential can't be used again. This holds even when the follow-up call that saves the replacement fails, which would leave you with neither credential usable from the vault.

For that reason, don't archive or delete a vault or vault credential from inside a `limited` sandbox as a way of replacing it. Calls that save vault credentials belong outside the sandbox, on your own machine, in CI or on your servers.